Claude Opus 5.5 "communicates more naturally," in the words of Anthropic's page for the on-demand webinar "Opus 5.5 for Work." The page also names three areas where Anthropic says the model has improved: writing, analysis and collaboration. Anthropic's team promises to show those improvements during the webinar, together with practical use cases that viewers can begin using right away, and the session was planned with time for Q&A at the end.